MCP tunnels on Claude Platform are workspace-scoped: each tunnel belongs to the workspace that was selected in the Claude Console when it was created. A tunnel is the research preview resource that routes traffic to MCP servers in a private network. This scoping shapes how archiving works. Before opening a tunnel's row menu and choosing **Archive** on the MCP tunnels page, an admin selects the workspace that holds the tunnel in the workspace picker in the sidebar.